**Admin here, third-party Claude Desktop deployment. How do I control which model `sonnet` resolves to?**

Set `anthropicFamilyTier` on the entry for that model in your `inferenceModels` list. As of Claude Desktop v19.39161.7 (December 21, 2026), that was how administrators of third-party (3P) deployments, the ones that use a provider such as Amazon Bedrock, Vertex AI or Foundry, chose what `opus` or `sonnet` means.

The setting mattered because the same release made `opus` mean Opus 5.6 and `sonnet` mean Sonnet 5.6 with all providers and most gateways, apart from some Amazon Bedrock exceptions. You may have nothing to do, though. If your `inferenceModels` list contains only older versions, the move to Opus 5.6 and Sonnet 5.6 left it unaffected.